**`is_error` and `status`: one or the other per block**

`is_error` and `status` cannot share a `tool_result` block in the Claude Messages API. `status` is the field that async tools use, with `"running"` for a slow call whose real result comes later and `"failed"` for a call that went wrong. Some SDK helpers add `is_error` automatically, and the Rust SDK's `error_result()` is an example. In that case, leave the helper out and write the block yourself, as in this failed result:

```json
{"type": "tool_result", "tool_use_id": "...", "content": "Missing input: package", "status": "failed"}
```